The `purview_sensitivity_labels` field of the Claude Compliance API's chat file metadata reports the Microsoft Purview sensitivity labels that a file had at upload. Its values are taken from unsigned text inside the file. Anthropic's API reference therefore describes them as a signal to alert on and not as proof of how the file is classified.